A librarian who runs a monthly genealogy evening is preparing a handout on researching Nazi Party membership. Visitors have asked her about doing this research with Claude, and she wants to state exactly which functions they would get before she recommends anything.

She finds the answer in the Claude marketplace listing of "NSDAP Archiv - DER SPIEGEL", a plugin for searching for members of the NSDAP, the Nazi Party. The listing names four tools, meaning the functions that the plugin provides:

- `answer_background_question`
- `get_feedback_contact`
- `get_membership_record`
- `search_membership_records`

Two of the four names, `search_membership_records` and `get_membership_record`, refer to membership records, and the listing says that DER SPIEGEL has made the Nazi Party membership records searchable. The other two names refer to a background question and a feedback contact. Her handout can list all four and point visitors to the "Add to Claude" link on the listing.